Halfway through a long refactoring session, Aisha decides to adjust her Claude Code configuration. Her habit from other tools is to quit and relaunch after every config change, and she is reluctant to interrupt the work for that.

A restart is usually unnecessary for the settings files. Claude Code reads three of them at session start: the shared project file `.claude/settings.json`, the personal project file `.claude/settings.local.json`, and the global file `~/.claude/settings.json`. For all three, most edits apply to the running session.

Aisha can open the appropriate file, make the change, save it and continue where she was. The word "most" matters: live application covers the majority of edits and is not promised for every one. If a particular change doesn't show up, a new session reads the files again at its start.